AI Fluency for Scientists (beta) is a Claude Academy course in which learners build three things. The first is a workspace where Claude already knows their research, so they can stop explaining it. The second is an agent that finds the new papers in their field and reports every week. The third is a five-task benchmark, meaning a fixed test for AI models, that shows whether a new model is better at their work.